# How to Set Up Performance Figures with the Client-Report Skill

This guide covers the first two steps of `client-report`, a skill in Anthropic's anthropics/financial-services repository that produces portfolio performance reports for clients.

**Fix the five parameters.** Record the client name and household. Choose a reporting period, which can be a quarter, year to date (YTD), annual or a custom range. Decide whether the report covers all accounts or one specific account. Select a benchmark, and gather the firm branding: logo, colors and disclaimers.

**Choose the benchmark from the IPS.** The options listed are the S&P 500, a 60/40 blend, or a custom benchmark matching the investment policy statement (IPS). The skill's instruction on this choice reads: "Benchmark selection matters — use the benchmark from the IPS, not whatever looks best".

**Calculate returns net of fees.** Net performance is required unless the client or compliance requires gross figures.

**Fill in the household summary.** It has three rows, for the portfolio, the benchmark and the +/- difference between them. Each row is reported over six periods: quarter to date (QTD), YTD, 1-year, 3-year annualized, 5-year annualized, and inception to date (ITD) annualized.

**Break the results down by account.** A second table gives each account its own row with the account type, value, QTD, YTD and benchmark, and it ends with a total row.

**Attach the disclosures.** Appropriate disclaimers and disclosures must always be included, with past performance and risk factors given as the examples.